**One change in my Claude API latency search came back ambiguous. Can I mark it "promising" or "partial win" in the options table?**

Neither label is available. When many latency changes are weighed on an eval for a Claude API workload, each lever's Status in the options table is exactly one of four values: kept, dropped, can't tell, or not tried. A lever here means one candidate change, such as caching or a different effort setting.

A change that was measured without a clear answer gets "can't tell". The figures behind that go in the Result column, which holds the ratio to the same pass's baseline with its interval. "Not tried" is for levers that weren't run, and it always comes with a reason.